**Keeping paths and URLs out of download errors**

Exception messages raised during a download may include the location of the file or the address it came from. Passing such a message along from your browser driver would carry those details into what the driver reports. Use constant wording that you chose in advance, whatever the exception says. In the beta browser toolset for Claude, available in the Anthropic Python and TypeScript SDKs, this applies to the `error` of a `download_failed` state change.